Priya maintains a small desktop coding assistant and wants to add a button that sets up a local tool server in one step. Before writing the confirmation screen, she looks for official sample code to copy. The proposal that covers her feature is SEP-1024, "MCP Client Security Requirements for Local Server Installation," a Final Standards Track proposal for the Model Context Protocol (MCP) created 2025-07-22. Its reference implementation entry is marked N/A, so it gives her no code. She works from its written requirements: show the full, untruncated command with all arguments and parameters, warn that the operation may be dangerous, require an affirmative approval, offer a cancel option, and stop if consent is missing or denied. Because SEP-1024 is preserved as a historical record, she should confirm the authoritative requirements in the current MCP specification and its changelog.